Joanne's neighbor has built a fence that she believes crosses onto her property. She is a retired teacher with no lawyer to call, and she wants advice from someone who works where she lives, not a general answer.

The Rocket Lawyer plugin in the Claude marketplace addresses this kind of need. According to Rocket Lawyer's listing, a user who has a legal question, or a situation that calls for an attorney's judgment, can describe it to Claude and be matched with a Rocket Lawyer attorney in the user's jurisdiction, meaning the area whose laws apply to the user. For Joanne, the step is to explain the fence dispute to Claude in her own words. The listing says the match follows from that description. To use the plugin she needs a Rocket Lawyer account, which is free to start.